Late on a Friday, a developer at an education company swaps the model in her Claude API integration to Claude Fable 5.1, and every call starts failing with this message:

"In order to access this model, your organization or Workspace must have data retention enabled."

She rotates her key and retries, with no change. The message is the kind of error that Covered Models, including Claude Fable 5.1, return when a request comes from a Workspace with data retention off. Her organization uses zero data retention, and Covered Models need 30-day retention unless Anthropic has expressly authorized otherwise. The fix is in the Claude Console rather than in her code: an Admin, Owner, or Primary Owner turns on "Standard data retention (30-day retention)" for that Workspace on the **Data retention** page. The default Workspace can't be changed this way, since its retention is managed at the organization level.